**Fixing common mistakes in a Python browser driver**

A driver operates the browser for Claude's browser use tool. In Anthropic's Python SDK it subclasses `BetaAbstractBrowserToolset20260801`, which is in beta. Below, `self.backend` is your wrapper around a browser automation library.

**A name is imported from the wrong module.** `ToolError` lives in `anthropic.tools`. The base class, `BetaBrowserState`, `BetaBrowserNavigateResult`, `BetaScreenshotResult`, `BetaToolsetCallContext`, and `BetaURLContext` live in `anthropic.tools.browser`. For `BetaBrowserNavigateInput`, `BetaBrowserScreenshotInput`, `BetaBrowserLeftClickInput`, and `BetaBrowserStateTabEntryParam`, use `anthropic.types.beta`.

**The driver has no state report, or drops its options.** Every driver needs `_browser_state`, with the leading underscore, and `__init__` should forward toolset options such as `url_policy` to the parent:

```python
def __init__(self, backend, **options):
    super().__init__(**options)
    self.backend = backend

def _browser_state(self, context: BetaToolsetCallContext) -> BetaBrowserState:
    return BetaBrowserState(
        tabs=[
            BetaBrowserStateTabEntryParam(
                tab_id=tab.id,
                title=tab.title,
                url=tab.url,
                active=tab.id == self.backend.active,
            )
            for tab in self.backend.tabs()
        ],
        state_changes=self.backend.drain_changes(),
    )
```

**`screenshot` returns the wrong shape.** Capture the tab named by `input.tab_id`, encode the image as base64, and return `BetaScreenshotResult(data=data, media_type="image/png")`. The spelling `mediaType` belongs to the TypeScript SDK.

**`left_click` seems to lack a result.** Returning `None` is correct. The method acts on `input.target` in `input.tab_id`, and Claude reads "Clicked."

**You want calls to begin sooner.** Open the driver, here a subclass named `MyBrowser` with your URL policy function, using `with MyBrowser(backend, url_policy=url_policy) as browser:`. Call `client.beta.messages.tool_runner` with `model="claude-opus-5-6"`, `max_tokens=1024`, `tools=[browser]`, your `messages`, `stream=True`, and `run_tools_eagerly=True`. The last option lets a call start before the response ends. Each item the runner yields is a stream, read with `stream.get_final_message()`.